Lerato, a data engineer at a university, inherited a nightly job built on curl commands. One command looks up a list record on Claude Platform and another pulls down its contents. She is porting the job to Python and needs to know which call does what.

The records are eligibility lists, which the Anthropic Python SDK reaches in beta through `client.beta.user_profiles.eligibility_lists`. To get the record, `retrieve(eligibility_list_id)` calls GET /v1/user_profiles/eligibility_lists/{eligibility_list_id} and returns a `BetaEligibilityList`. To get the contents, `download(eligibility_list_id)` calls GET /v1/user_profiles/eligibility_lists/{eligibility_list_id}/content and returns a `BinaryAPIResponse`. A third method, `list(**params)`, calls GET /v1/user_profiles/eligibility_lists and returns a `SyncPageCursor[BetaEligibilityList]`.

```python
# client: Anthropic Python SDK client; params: the request parameters
lists = client.beta.user_profiles.eligibility_lists
page = lists.list(**params)
record = lists.retrieve(eligibility_list_id)
content = lists.download(eligibility_list_id)
```